**A conversation about consolidating on one AWS option**

Priya's team runs three long-output services on Claude Opus 5.6, Claude Mythos 5.1 and Claude Fable 5.1. All three use Resumable Messages, the Messages API beta that pauses a long turn and continues it in another request with a resumption token. She asked Tomas whether one AWS option could host them all.

**Priya:** Could everything go on Claude Platform on AWS?

**Tomas:** The Opus and Fable services could. The Mythos one couldn't count on Resumable Messages, because that platform's list has no Mythos model.

**Priya:** Then Bedrock?

**Tomas:** Claude Mythos 5.1 is fine on either offering. Amazon Bedrock pairs it with Claude Mythos 5, and Amazon Bedrock (bedrock-runtime) pairs it with Claude Mythos 5.2. The gap is Claude Opus 5.6, which neither one lists. Claude Platform on AWS is its only AWS option, and Microsoft Foundry (hosted on Azure) doesn't list it either.

**Priya:** And the Fable service?

**Tomas:** It can go anywhere among the three. Claude Fable 5.1 and Claude Fable 5 are on every AWS list.

**Priya:** So we split, or we change a model.

**Tomas:** Yes. With Claude Opus 5.5 in place of Claude Opus 5.6, either Bedrock offering lists all three models.

**Priya:** Our existing Bedrock wrapper uses Converse.

**Tomas:** On bedrock-runtime that rules the beta out. InvokeModel is the only supported route.

**Priya:** Any location limits?

**Tomas:** AWS GovCloud. Resumable Messages aren't available there on Amazon Bedrock or on bedrock-runtime.